Comparing effort levels, which means sending one prompt to Claude at every effort level and measuring tokens and time, has stable status. It is eligible for ZDR (zero data retention), with restrictions that apply to Covered Models. The status is stable on each of these platforms:

- Claude API
- Claude Platform on AWS
- Amazon Bedrock
- Amazon Bedrock (bedrock-runtime)
- Microsoft Foundry
- Claude Models on Google Cloud (Anthropic managed)
- Claude Models on Google Cloud (Google managed)